A librarian running an evening electronics club has just put new firmware on an M5Stack board. It sits on a waiting screen while diagnostic lines keep repeating in its output, and a club member suggests it has frozen. According to the m5-onboard skill in Anthropic's cwc-makers plugin, this is expected. UIFlow 2.0, the firmware the skill flashes onto M5Stack ESP32 devices, prints asyncio diagnostics while it waits at the pairing screen. The skill calls this the idle heap-debug loop, states that it is normal, and says not to interpret it as a hang. For a flashed device where something else feels broken, the skill points to `smoke_test.py`, which checks I2C, the LCD, the speaker and the buttons.